**Q: What does Anthropic's 2026 Agentic Coding Trends Report list under impact trends?**

The part of the report titled "Impact trends: What agents may change in 2026" covers three trends, numbered 6 through 8. Trend 6 is that productivity gains reshape software development economics. Trend 7 is that non-technical use cases expand across organizations, meaning teams outside engineering build their own tools with coding agents. Trend 8 is that agentic coding improves security defenses but also offensive uses. Each of the three comes with three predictions from Anthropic. As the words "may change" in the title indicate, the predictions are forecasts for 2026.